An events-ticketing startup plans to pipe its release agent's output into a team channel, under two fixed headings: one for the release note and one for how the deploy went. The developer built the agent by following the Python async tools tutorial for Claude Managed Agents, which is in beta, using `claude-opus-5-6`.

Expecting both items is reasonable, but counting on them is not. The program asks for a deploy, asks for a draft while the custom tool runs, and prints whatever text comes back:

```python
case "agent.message":
    for block in event.content:
        if block.type == "text":
            print(block.text)
```

Those printed messages usually hold the release note draft and the deploy's outcome. "Usually" is the guarantee on offer, and nothing in the loop checks that either piece showed up. The channel integration should cope with a run where one heading has nothing to go under it. The `Session idle: end_turn` line shows only that the turn ended.